A construction-estimating tool reaches Claude through Vertex. Its developer drafts a ranked savings plan from features he has used on the first-party Claude API and begins computing a ceiling for each one.

One check comes earlier than the arithmetic. First-party availability cannot be assumed to carry over to Bedrock, Vertex, Foundry, Claude Platform on AWS, or Claude Models on Google Cloud (Anthropic managed), and per-platform availability changes across releases. So he looks up every candidate lever against current platform availability for Vertex.

Any lever that Vertex doesn't support is removed before sizing, because a change that cannot ship on the target platform is not worth ranking. It is not deleted silently: the report lists it under "skipped" together with the availability reason. Only the levers that survive this filter get a savings ceiling and a place in the ranked shortlist.